Part 3 of the cold-start-interview skill, in the commercial-legal plugin of Anthropic's claude-for-legal GitHub repository, covers escalation and is allotted about 1-2 minutes. The skill is the setup interview that learns how a contracts team works. Before asking any escalation questions, Claude is told to request an existing escalation matrix, approval thresholds document or delegation of authority. The preferred document is the one set at team or department level. That shared version becomes the baseline, and Claude asks about the user's personal overrides separately.